**What does a bare-bones tool-using agent loop look like on the Claude Messages API in Python?**

Call the model, save its reply, stop on `"end_turn"`, and otherwise run the requested tools. A simplified version with `claude-opus-5-6`:

```python
messages = [{"role": "user", "content": task}]
while True:
    response = client.messages.create(
        model="claude-opus-5-6",
        max_tokens=1024,
        messages=messages,
        tools=tools,
    )
    messages.append({"role": "assistant", "content": response.content})
    if response.stop_reason == "end_turn":
        break
    for block in response.content:
        if block.type == "tool_use":
            result = execute_tool(block.name, block.input)
            messages.append(
                {
                    "role": "user",
                    "content": [
                        {
                            "type": "tool_result",
                            "tool_use_id": block.id,
                            "content": result,
                        }
                    ],
                }
            )
```

You supply `task`, `tools` and the `execute_tool` function. Each result goes back in a user message, with `tool_use_id` set to the ID of the `tool_use` block it answers. Claude Managed Agents (beta) can replace most of this code.